**The parts of the Claude Academy MCP chatbot**

The Claude Academy course "Building with the Claude API" teaches the Model Context Protocol (MCP) through a hands-on project: a chatbot that runs in a command-line interface (CLI). A user types at a chat prompt and interacts with a collection of documents. The purpose of the project is to show how MCP clients and MCP servers work together, so the learner gets practical experience with both sides of the architecture.

Two components make up the system, and messages travel between them in both directions. The MCP client handles user interactions, meaning the user's side of the conversation. The custom MCP server manages document operations. A learner who has finished the setup should be able to say which component does which job.

The server's work is expressed as two tools. One tool reads the contents of a document, and the other updates a document. The collection that these tools reach holds four files: document.pdf, spreadsheet.xlsx, report.txt and spec.md. To keep the project simple, every document is stored in memory, and no database has to be installed or configured. The two tools are not present in the starter project; the learner builds them in the lessons that follow the setup.

In the project directory, the main files include `main.py`, `mcp_client.py` and `mcp_server.py`. The application is launched through `main.py`, a Python script, and a chat prompt appears when it starts successfully.